When HubSpot marketing email needs diagnosis, the questions concern delivery, clicks, unsubscribes and the conversion that happens downstream of the message. The Claude marketplace lists a plugin, HubSpot Skills - Automations.app, with an Agent Skill whose described purpose is to diagnose those four measures. Within the plugin's list of included skills, it appears as hubspot-email-performance.